**Pointing a command at its plugin's script**

For a Claude Code plugin command to address a script that ships with the plugin, the path should begin with the plugin root variable:

```markdown
!`node ${CLAUDE_PLUGIN_ROOT}/scripts/analyze.js`
```

Starting the path with `./` is labeled wrong, as in this line:

```markdown
!`node ./scripts/analyze.js`
```

The command-development skill in Anthropic's plugin-dev plugin files this error first among its common mistakes, under the name "Using relative paths instead of ${CLAUDE_PLUGIN_ROOT}".